**I'm poking around the skill-creator plugin and found a file called analysis.json. What writes it, and where is it supposed to live?**

That file comes from the post-hoc analyzer. In the skill-creator plugin, which is part of the GitHub repository anthropics/claude-plugins-official, `analysis.json` is defined as the post-hoc analyzer's output, and its location is `<grading-dir>/analysis.json`, where `<grading-dir>` stands for the grading directory.

It shares that directory with the blind comparator's output, which is stored as `<grading-dir>/comparison-N.json`. The two files have different authors: the blind comparator writes the comparison files, and the post-hoc analyzer writes `analysis.json`. The plugin documents both formats in `skills/skill-creator/references/schemas.md`.